Staff at an auction house notice that their lot-description plugin has new content, yet the release pipeline promoted nothing this week. The developer had fixed members on one version and assumed that nothing else could get through.

That step is called pinning in the Plugins API for Claude Enterprise organizations: setting `served_version_id` with `POST /v1/organizations/plugins/{plugin_id}`. A pin always holds back your own uploads, which are stored without being served. It does not always hold back a version that an administrator saves in claude.ai, and such a version can become the served one.

The pipeline can compare the plugin's `served_version_id` with its own record of the last ID it set. It should also send the wanted ID at the end of every run, since each successful request sets the pin through the API again and cancels any wait. That request accepts an Enterprise Admin API key with `write:plugins`.